An in-house attorney at a bicycle importer receives a distribution agreement written in Italian. She reads the language passably but her business team does not, and she is unsure how an AI-assisted review would treat the document.

The `/review-contract` skill in Anthropic's Legal Productivity Plugin leaves the decision to her. When a contract is in a language other than English, the skill instructs Claude to point that out and then ask which of two things the user wants: a translation, or a review in the original language.

She can start the usual way, with a file or URL:

```
/review-contract <contract file or URL>
```

Pasted text is accepted too. Claude is told to note that the agreement is not in English and put the question to her, and she picks whichever option suits her readers.